An IT consultant is preparing Slack rollouts of Claude for several client organizations. Before booking kickoff meetings, he wants a short list of existing organization settings that would stop the project.

The product is Claude Tag, where Claude works in Slack channels under its own service accounts. It isn't available to an organization with a customer-managed encryption (CMEK) policy. It also isn't available to an organization that has the HIPAA configuration applied to Claude Code (local mode) and Cowork (local mode).

He should ask each client's administrator about both settings first. A third question belongs on the list: Claude Tag retains channel memory and session transcripts, so organizations with Zero Data Retention (ZDR) enabled can't use it either. A yes to any of the three means Claude Tag is unavailable to that client.